**Changing what the plugin knows about a team**

To adjust what Anthropic's claude-for-legal contracts plugin knows about a legal team, a user edits plain-English prose instead of a config file. One document describes the team, and all the plugin's other skills consult it before they act. The document is produced by the cold-start interview of the Commercial Counsel plugin (`commercial-legal`) and is saved here:

```
~/.claude/plugins/config/claude-for-legal/commercial-legal/CLAUDE.md
```